Marguerite is a data engineer whose code depends on a database and two outside APIs. Her workaround is to query the database in a separate client, export a few rows, and paste them into the conversation so her assistant knows what the data looks like. The pasted samples go stale quickly.

The feature she wants is Claude Code's support for MCP servers. MCP is an open standard, and an MCP server supplies additional tools to the assistant it is connected to. Claude Code ships with file operations, terminal access and web access, and each connected MCP server extends that set. The added tools can be specialized for databases, for APIs, or for any other service a developer works with. For Marguerite, the step is to connect an MCP server that provides tools for her database to Claude Code, her terminal-based assistant.